List project collaborators is an endpoint of the Claude Compliance API, called as `GET /v1/compliance/apps/projects/{project_id}/collaborators`. It returns the users, groups and organization-wide grants on the Claude project named by `project_id`. Each entry in the response stands for one active role assignment on that project, meaning one principal (a user, a group, an organization or the holders of an organization-level role) paired with the project role it was granted.